An organization that wants to clear its records about security controls from the Security posture page in claude.ai cannot do so while the feature is turned off or unavailable to it. In that state the page lets no one view or clear those records, called attestations, or the comments saved with them. Anthropic continues to store the fields and the comments throughout, because turning Security posture off or losing its availability deletes neither part.